**The Claude GitHub App**

The Claude GitHub App, found at github.com/apps/claude, is the single app behind every Claude feature that integrates with GitHub. Those features include the Claude Code GitHub Action (which runs Claude Code inside repository workflows), Code Review, and auto-fix for pull requests in cloud sessions. A GitHub App carries one permission set that covers all of its features. As a result, the Claude GitHub App asks for some permissions that the Claude Code GitHub Action never uses on its own.